Hikers ask a trail-planning app things like "Where can I refill water on stage nine?" Behind the scenes, the app sends Claude Sonnet 5.6 an entire long-distance guidebook. The replies wander into other stages, and the developer has started cutting out chapters by hand before each request.

A prompting technique for long documents addresses this: ground the response in quotes. The prompt asks Claude to pull out the relevant parts of the document first and to carry out the task only afterward. On current Claude models (Claude 4.6 and later, and Claude Haiku 4.5), the quoting step helps Claude concentrate on the content that matters and ignore the remainder of the document.

After the guidebook text, the developer ends the prompt this way:

```text
Find quotes from the guidebook about water sources on stage nine. Place these in <quotes> tags. Then, based on these quotes, answer the hiker's question.
```